**A 403 on the first attempt to create an environment**

Kwame has just joined a fintech infrastructure team and is scripting a test setup for Claude Code runners. His headers and token look right, yet his POST to `https://api.anthropic.com/v1/code/runners/self-hosted/pools` fails with a `403` `permission_error`:

```text
self-hosted runners are disabled by your organization's policy
```

The message points to an organization setting. Self-hosted environments, which run Claude Code cloud sessions on a runner image the team builds and maintains, are in public beta on Team and Enterprise plans. The API call that creates one keeps failing with this error until an Owner turns on **Allow self-hosted environments** for the organization. Kwame's next step is to ask an Owner to enable that setting and then send the create request again.